Attestations made in Security posture, the claude.ai Organization settings page headed Security Center, are stored by Anthropic. Each one is a person's recorded statement of how the organization stands on a recommended security control: Completed, Accepted risk or Failed. For every control, Anthropic holds the latest attestation along with any comment saved with it. Using customer-managed encryption keys, zero data retention for Claude Code, or a HIPAA-ready Enterprise plan does not exempt an organization from this storage.